**Capping effort in Claude Code across an organization**

An administrator who wants a ceiling on the effort level in Claude Code needs a cap rather than a default. A managed `effortLevel` value gives way when a developer runs `/effort`, sets `CLAUDE_CODE_EFFORT_LEVEL`, or launches with `--effort`. The ceiling comes from `maxEffortLevel`. On Claude Code v2.1.267 or later, the lowest cap in any admin source applies, a developer's own lower cap is honored, and no source can raise it.